**A reminder that vanished while nobody typed anything**

A research agent gets a one-turn note, calls a fetch tool, and receives the fetched page. By that second request the note is already cleared, although the person using the product has sent nothing. The explanation is that tool output travels in a user message, and the Claude API counts a user message containing only `tool_result` blocks as the next user message. That is the defined behavior of `"clear_at": "next_user_message"` on a `role: "system"` message, under beta `mid-conversation-system-clear-at-2026-08-21`.